**Where's the off switch for one customer's ZDR on the Claude API?**

*Pretty new here. I see `efs_edc_20261119` on their user profile and figured that was the toggle.*

That key isn't a toggle. It's the mark that tells Anthropic you established the end customer's eligibility for zero data retention (ZDR), and clearing it doesn't change how their requests are sent. You end ZDR by no longer sending that customer's requests with ZDR.

Whether to clear the mark afterward is a separate decision. Remove it only if the customer doesn't also have Enterprise Frontier Safeguards through your platform. If they do have it through you, stop the ZDR requests and leave the mark in place. If they don't, you can remove the mark once the ZDR requests have stopped.